Four kinds of tool configuration can go in the tools array of a Claude Managed Agents agent on Amazon Bedrock (beta). They are the agent toolset (`BetaManagedAgentsAgentToolset20260401Params`), an MCP toolset (`BetaManagedAgentsMCPToolsetParams`), a custom tool (`BetaManagedAgentsCustomToolParams`) and the memory toolset (`BetaManagedAgentsMemoryToolset20261030Params`). Together they make up the union `BetaManagedAgentsBedrockAgentToolParams`. When the API returns tool configurations, it uses the counterpart union shown here.

```
BetaManagedAgentsBedrockAgentTool =
  BetaManagedAgentsAgentToolset20260401 or
  BetaManagedAgentsMCPToolset or
  BetaManagedAgentsCustomTool or
  BetaManagedAgentsMemoryToolset20261030
```